Felix, a product manager, spent a week working in Claude Desktop through his company's cloud provider, which IT kept available alongside Claude Enterprise. Now he wants to switch back and bring that week's work with him.

He chooses **Log out** from the account menu and clicks **Or sign in with Claude.ai** on the welcome screen. Claude restarts, he signs in, and his Claude Enterprise work is where he left it. Projects and scheduled tasks that he created with the cloud provider also appear.

Chats and sessions that he started with the cloud provider take a manual step. In **Settings > Privacy > Import**, Felix clicks **Import…** to add them. On the same screen he clicks **Add to memory** until **Notes from Cowork** disappears, which works only while memory is turned on in his settings.